**Worked example: document mentions with two MCP resources in Python**

A chat application built on Claude should let users type `@document_name` to reference a file. The feature needs two operations. When the user types `@`, the application shows the available documents for autocomplete. When the user submits a message containing a mention, the application injects that document's contents into the prompt sent to Claude.

Both operations fetch data, so each becomes a resource on an MCP (Model Context Protocol) server. In the MCP Python SDK, a resource is a function marked with the `@mcp.resource()` decorator, which takes the resource's URI and a `mime_type` parameter. The same decorator defines direct resources (static URI) and templated resources (URI with parameters).

The autocomplete list is a direct resource. Here `docs` holds the server's documents, keyed by ID:

```python
@mcp.resource(
    "docs://documents",
    mime_type="application/json"
)
def list_docs() -> list[str]:
    return list(docs.keys())
```

Fetching one document needs an ID, so it is a templated resource. It raises a `ValueError` when the ID is unknown:

```python
@mcp.resource(
    "docs://documents/{doc_id}",
    mime_type="text/plain"
)
def fetch_doc(doc_id: str) -> str:
    if doc_id not in docs:
        raise ValueError(f"Doc with id {doc_id} not found")
    return docs[doc_id]
```

Suppose the user types `@`. The client reads `docs://documents`, receives names such as `deposition.md` and `report.pdf`, and displays them. The user picks `report.pdf` and sends the message. The client then reads the templated resource with `report.pdf` as the `doc_id` and adds the returned text to the prompt before it goes to Claude.